Four chores land on the new admin of a karaoke-lyrics app in one morning: cap monthly spend, ask for more throughput, issue a key for a new worker, and remove a departed teammate. She also looks for a credit balance to top up. The app runs on Claude Platform on AWS, the Anthropic-operated Claude API tied to an AWS account.

There is no prepaid balance to refill. Usage is billed through AWS Marketplace in Claude Consumption Units rather than prepaid credits.

The chores split across three places:

| Chore | Where |
| --- | --- |
| Set a spend limit | Claude Console |
| Request higher rate limits | Claude Console |
| Generate an API key | AWS Console |
| Manage organization membership | AWS IAM |

So the worker's key doesn't come from the Claude Console, and the departed teammate isn't removed there either.